Claude for iOS hands content such as drafted emails and calendar events to the device's apps, and those apps may format it slightly differently than Claude does. Some features of the integration may also vary depending on the iOS version on the device. When something doesn't look as expected, the content can always be edited in the destination app, meaning the app that receives it, before it is sent or saved.